# How to keep thinking blocks intact in a streaming Claude API tool loop

A streamed response arrives as events, but the next request needs whole content blocks. These steps apply in any Claude SDK language.

1. **Let the SDK assemble the message.** Use the SDK's helper for getting the final message. It builds each thinking block with its signature, the encrypted form of the full thinking, still attached.

2. **Know why hand assembly goes wrong.** The `content_block_start` event for a thinking block carries `{"type":"thinking","thinking":"","signature":""}`. The signature comes later, in exactly one `signature_delta`, after the `thinking_delta` events and before `content_block_stop`. Code that collects only thinking text finishes with a blank signature.

3. **Handle the redacted type separately.** A `redacted_thinking` block, which the API can return when some reasoning is redacted for safety, consists of encrypted data with no text. Its whole content is in `content_block_start`, although an estimated token count can come afterward. Don't confuse it with the empty `thinking` block that `display: "omitted"` yields.

4. **Avoid assumptions about number and position.** Thinking blocks lead `content`, before any `text` or `tool_use` block, but a response may hold zero, one or several back to back. When server tools run, additional ones can show up after a tool result in that same response. Any given block contains reasoning or one progress update.

5. **Return both block types.** Append the assembled `content` to `messages` unchanged, as one assistant message. A filter that retains only `thinking` blocks silently removes `redacted_thinking` blocks, and the turn breaks.